**`expectedName` stays on the entry after a move**

`expectedName` isn't a temporary setting to clean up once a plugin marketplace has moved. In Claude Desktop on 3P, an administrator sets it on the new `allowedPluginMarketplaces` entry, equal to the `name` in the marketplace's `marketplace.json` catalog, and then leaves it there. It protects devices that haven't loaded the new source yet. If the entry lacks `expectedName`, such a device removes the old marketplace and uninstalls its plugins. The move procedure requires Claude Desktop 3.6556.1 or later on every device.